**Quick check before I ship a TypeScript agent on the Claude API: does `toolRunner` upload the full history on every step?**

Not by default, if two conditions hold. When your SDK release includes the message thread helper (`@anthropic-ai/sdk` 1.2.0 or later; Python `anthropic` 2.2.0 or later) and the platform supports threads, the beta tool runner runs on a message thread without being asked. A message thread is a beta Messages API feature that holds the conversation server-side briefly, so later requests carry just the new messages.

Opting out is a choice you make at creation time:

```typescript
toolRunner({ ..., thread: false })
```

```python
tool_runner(..., thread=False)
```

The `...` stands for your other runner arguments. Other SDK languages spell the option their own way.